# Initial events in the `anthropic_beta_deployment` data source

The Anthropic Terraform provider, installed from the address `anthropics/anthropic`, manages an Anthropic organization and Claude Managed Agents resources as code. It is public beta software, and later releases may bring breaking changes. Its `anthropic_beta_deployment` data source describes a deployment, which is a configured instance of an agent bound to an environment, credentials, initial events and an optional schedule.

Initial events appear in the read-only attribute `initial_events`. It is a list of the events sent to each session immediately after that session is created. The nested schema has three read-only attributes: `system_message`, `user_define_outcome` and `user_message`.

**`system_message`.** Its `content` attribute is a list of system content blocks to append. These blocks are text-only. The sole block attribute is `text`, and inside it a string also named `text` holds the text content.

**`user_define_outcome`.** This attribute has three read-only fields. The string `description` states what the agent should produce and serves as the task specification. The number `max_iterations` limits the cycles of evaluation and revision. The nested `rubric` says how to grade the outcome.

**`user_message`.** Its `content` attribute is an array of content blocks for the user message. The block schema offers `document`, `image` and `text`.

The two message attributes share the field name `content` but differ in range. A system message carries only text, while a user message has room for documents and images as well. The outcome attribute has no direct `content` list, and it describes the task through `description`, `max_iterations` and `rubric`.